A typeface foundry's build tool has a kerning agent and a proof-sheet agent in one session. The developer expected them to be sealed off from each other, yet the proof agent could open the font file that the kerning agent had just saved, while knowing nothing about the kerning conversation.

Both observations match the design of multiagent sessions in Claude Managed Agents (beta, header `managed-agents-2026-04-01`). Each agent runs in a session thread, a context-isolated event stream with its own conversation history. Resources are not divided that way. All agents in the session use one sandbox, one filesystem and the same vault credentials.

Files therefore work as a handoff: the lead agent can tell the proof agent which path to read. Decisions that exist only in the kerning agent's conversation have to be passed along in the delegated task or written to a file.